**Claude voice mode troubleshooting: Claude keeps interrupting**

Claude voice mode, in beta on all plans, lets a user talk with Claude aloud. When Claude keeps interrupting, the user can try pausing less between thoughts or switch to push-to-talk mode, which gives more control over when Claude listens because a button is held while speaking. Moving to a quieter environment can also help, as background noise can sometimes cause false interruptions.